**We're thinking about a loft conversion, but right now we also have a blocked drain. Does Claude's Checkatrade plugin handle both kinds of thing, or only small fixes?**

It handles both. The listing for the Checkatrade plugin names bigger projects such as a renovation, loft conversion or extension, and it also names a blocked drain or toilet. Its other examples include a leaking or dripping tap, a broken boiler, no hot water, a burst pipe, faulty wiring, a tripping fuse box, a roof leak or missing tiles, and damp. Odd jobs for a handyman, repairs and emergency callouts are on the list as well. For any of these, you give Claude a UK postcode and describe the job, and it returns ranked local tradespeople.